**Fixed terms and adjustable controls on Claude Fable 5.2**

Some properties of Claude Fable 5.2 (`claude-fable-5-2`) come with the model, and others are choices left to the developer. Sorting them shows where tuning is possible.

| Property | Fixed or adjustable | Detail |
| :---- | :---- | :---- |
| Thinking mode | Fixed | Adaptive, always on |
| Data retention | Fixed | 30 days required |
| Effort | Adjustable | Default `high` on the Claude API |
| Fast mode | Adjustable | Messages API requests, premium pricing |

The thinking mode is fixed in two senses. Adaptive thinking, which lets the model decide how much to think, has no alternative on Claude Fable 5.2, and it has no off switch.

Retention is a condition of using the model. Claude Fable 5.2 requires that data be retained for 30 days, and it isn't offered under legacy zero data retention (Legacy ZDR). The one exception lies with Anthropic, which can expressly authorize it. Details appear under model-specific data retention requirements.

Effort is the parameter that steers adaptive thinking. It is the control for three linked quantities, thinking depth, latency and cost, and it is meant to be chosen workload by workload. A multistep research agent and a short summarizer can therefore share the model and use different levels.

Fast mode addresses output speed. It makes Claude Fable 5.2 produce output faster in Messages API requests, in exchange for a premium price.